An admin who needs more help with a cloud account that won't verify or link in the Verification Portal isn't limited to the organization's Anthropic account team. The other option, for AWS, Google Cloud, and Azure alike, is Anthropic support. Its entry point is the article at https://support.claude.com/en/articles/9015913-how-to-get-support. Mention the organization's name, the ID of the cloud account, and the exact message in the request.